The Copilot Money connector, which links the Copilot Money personal finance app to Claude, has nine investment tools. Every name begins with `get-investment-`, and the names refer to holdings, allocation, balance history, performance, benchmarks, holding price history and top movers:

```
get-investment-holdings
get-investment-aggregated-holdings
get-investment-allocation
get-investment-balance-history
get-investment-performance
get-investment-benchmarks
get-investment-benchmark-performance
get-investment-holding-price-history
get-investment-top-movers
```

The connector as a whole is currently read-only.